**`pause_turn` on a Claude message thread, no SDK helper. What goes in `messages`?**

An empty list. When a response in a message thread (Claude API beta) stops with `stop_reason: "pause_turn"`, continue from that paused response's `id` and add nothing. A new `user` message is rejected for as long as the turn is paused. Here is the call in Python, where `paused` is the response that stopped:

```python
resumed = client.beta.messages.create(
    model="claude-opus-5-6",
    max_tokens=1024,
    messages=[],
    thread={"type": "continue", "previous_message_id": paused.id},
    betas=["message-threads-2026-08-12"],
)
```

Repeat the other fixed fields from your create request too. One exception applies: a request that enables Resumable Messages, also in beta, follows separate steps after a `max_tokens`, `server_timeout`, or `pause_turn` stop.